# How to list GitHub, GHE and GitLab integration changes with the Compliance API

Source-control integrations produce several activity types in the Compliance API. Pass them to the `activity_types[]` filter of `GET /v1/compliance/activities`.

1. **Start with App installations.** `github_app_installation_linked` shows that an installation of the Claude GitHub App or the Claude Approvals GitHub App, meaning a GitHub organization or user account with the App installed, was linked to your organization. Claude Code features can then act on that account's repositories through it. `github_app_installation_unlinked` shows when that access through the installation ended.

2. **Add personal token imports.** `github_token_import` logs each attempt by a user to import a personal GitHub access token for Claude Code. Read the `result` field, which reports imported, rejected, or failed.

3. **Add GHE activity.** Admin actions are `ghe_configuration_created`, `ghe_configuration_updated` and `ghe_configuration_deleted`. Users connecting to or disconnecting from a GHE instance produce `ghe_user_connected` and `ghe_user_disconnected`. A failed webhook signature validation produces `ghe_webhook_signature_invalid`.

4. **Add self-managed GitLab.** `gitlab_configuration_created` means an organization admin set up a self-managed GitLab configuration for syncing plugin marketplaces. `gitlab_configuration_updated` and `gitlab_configuration_deleted` record an admin updating or deleting one.

5. **Send the request.** This one covers the two update types:

```
GET /v1/compliance/activities?activity_types[]=ghe_configuration_updated&activity_types[]=gitlab_configuration_updated
```

Both update types include previous/new field pairs for changed settings only. They never contain secret credentials and indicate only whether a secret was replaced. `activity_types[]` cannot be combined with `exclude_activity_types[]` in the same request.